**My Zoom WebSocket client keeps dropping and reconnecting over and over. What usually causes that?**

Three common causes appear in the WebSockets troubleshooting guide of the partner-built Zoom plugin for Claude.

One is an expired access token. The guide says tokens typically last about 1 hour, so a connection that fails around that mark points toward the token.

Another is the single-connection limit per subscription. When a new connection opens on a subscription, it may close the previous one.

The last is a client with no heartbeat or keep-alive handling, meaning code that deals with the periodic signals used to keep a connection alive. Check your client against all three when diagnosing disconnects or reconnect loops on a Zoom WebSockets event subscription.